**Q: What fields go in a data subject request log, per Anthropic's compliance-check skill?**

A: There are six. The compliance-check skill in Anthropic's Legal Productivity Plugin says the log entry for a data subject request (an individual's request concerning their personal data) should record:

- Date received
- Request type
- Requester identity
- Applicable regulation
- Response deadline
- Assigned handler

Logging is the fourth and last step of the skill's intake process, following identification of the request type, identification of the applicable regulation, and verification of the requester's identity. The skill assists with legal workflows but does not provide legal advice.